Being listed on the mistaken tunnel doesn't qualify a token or certificate authority (CA) for removal. After you correct a Claude Enterprise MCP tunnel domain or ID, ask of each one whether an install of that tunnel depends on it, and keep it if so. Leave CAs on the correct tunnel unrevoked as well, since this cleanup revokes a CA on the wrong tunnel alone. Both rules govern the stage called **Revoke the unused credentials**.